Installing an SDK is only one piece of getting a first request through to the Anthropic-run Claude API from a Google Cloud project. The initial setup also calls for subscribing in Google Cloud Marketplace, turning on two services, and having an organization with Anthropic. A developer who has written correct client code but skipped any of the three has not finished onboarding to Claude Models on Google Cloud (Anthropic managed).